**Q: I'm about to run a repo-wide audit with the Claude Agent SDK. I want no nested subagents, five running at most, and a stop around $5. What are the options in both languages?**

Set depth and concurrency through `env`, and spend through the budget option.

Python:

```python
options=ClaudeAgentOptions(
    allowed_tools=["Read", "Grep", "Glob", "Agent"],
    env={
        "CLAUDE_CODE_MAX_SUBAGENT_SPAWN_DEPTH": "1",
        "CLAUDE_CODE_MAX_CONCURRENT_SUBAGENTS": "5",
    },
    max_budget_usd=5.0,
)
```

TypeScript:

```typescript
options: {
  allowedTools: ["Read", "Grep", "Glob", "Agent"],
  env: {
    ...process.env,
    CLAUDE_CODE_MAX_SUBAGENT_SPAWN_DEPTH: "1",
    CLAUDE_CODE_MAX_CONCURRENT_SUBAGENTS: "5",
  },
  maxBudgetUsd: 5,
}
```

Depth `"1"` stops subagents from using the Agent tool to spawn others, and the query stops once estimated spend reaches $5. TypeScript needs the `process.env` spread because its `env` replaces the subprocess environment. Use TypeScript SDK v0.3.219 or Python SDK v0.2.127 or later.